In late October 2024, a graduate student heard that Claude could now run code on data and wondered whether it was limited to certain accounts. It was not. When Anthropic launched the analysis tool on October 24, 2024, it was available to all Claude.ai users. The analysis tool was a built-in Claude.ai feature that let Claude write and run JavaScript code. Its status at launch was feature preview, and a user could turn the preview on by logging into Claude.ai. The student therefore had access as a Claude.ai user, under that preview label. This describes the situation at launch; Anthropic announced on November 5, 2025 that the tool was being replaced by code execution capabilities.